**Q: We get Claude through Microsoft Foundry, and another team uses Bedrock. I thought desktop control was only offered on Anthropic's own API. Still true?**

No, both teams are covered. The computer use tool, which lets Claude take screenshots and control a mouse and keyboard, is listed as stable on all of these platforms:

- Claude API
- Amazon Bedrock, including bedrock-runtime
- Claude Platform on AWS
- Claude Models on Google Cloud, both Anthropic managed and Google managed
- Microsoft Foundry

Tool versions still depend on the model. Claude Opus 4.7, Claude Opus 4.6, Claude Sonnet 4.6 and Claude Opus 4.5 work only with `computer_20251124`, which requires a beta header, so confirm which version your model takes.